**Why a test user can't enter a $75 USD cap**

A test user who tries to set $75 USD as the monthly cap for a Linked billing app (Claude Platform OAuth, beta) is over the maximum of $50 USD, which is also the figure the amount field starts with. Skipping the cap isn't an option: **Continue without a limit** doesn't appear, and the Console can't remove a cap. These are the caps-while-testing rules, in force while the app is in testing, in review, or not approved.